Every morning a risk analyst pulls numbers from several places and writes up what moved overnight before her manager can sign off. She wonders how much of that first draft could be prepared for her, and from which inputs.

Anthropic's guide "The AI investment firm" describes this as the daily risk commentary use case. Each morning, an agent reads positions, sensitivities and market data. It also reads the results of the firm's coded checks against three sets of rules: its risk limits, its investment guidelines and its concentration limits. The agent takes the results of those checks as an input. From all of this it produces three things. It explains what changed, broken down by desk and by asset class. It flags positions that are close to a limit. It also drafts the sign-off commentary, which risk managers review before they sign off.